Work on contacts, proposals, purchase orders and basic company data in a Bling ERP account is covered by a group of tools available from Claude. For contacts there are `createContact` and `getContact`, for proposals `createProposal` and `getProposal`, for purchasing `createPurchaseOrder` and `getPurchaseOrder`, and for company data `getCompanyBasicData`. All seven belong to Bling MCP, the Model Context Protocol connector for Bling in the Claude marketplace.